**Q: For a stdio MCP server in a Claude Code plugin, users can keep the database credentials in a `.env` file instead of typing export commands, can't they?**

Yes. The documentation template in the authentication reference of the plugin-dev toolkit's mcp-integration skill offers a `.env` file as an alternative to exporting each variable. It tells users to add that file to `.gitignore`. The template's file looks like this:

```
DATABASE_URL=postgresql://localhost:5432/mydb
DB_USER=myuser
DB_PASSWORD=mypassword
```

The template also includes a loading step, with two commands to choose from: `source .env` or `export $(cat .env | xargs)`.